**Our developers keep asking whether the trust warning on Claude Code plugins means our internal ones are unsafe. Can I add a line saying IT has checked them?**

You can, with `pluginTrustMessage`. This string setting adds your organization's own text to the plugin trust warning that Claude Code shows in the `/plugin` details pane, and confirming that plugins from an internal marketplace are vetted is a typical use. It is managed-only, so put it in the settings your organization deploys, such as `managed-settings.json`:

```json
{
  "pluginTrustMessage": "All plugins from our marketplace are approved by IT"
}
```

By default the key is unset, and Claude Code shows the standard warning alone.